Before each release, a QA engineer creates a throwaway sandbox by hand and compares it with what he submitted, because a cluster once accepted an object while silently omitting a field.

On the direct path (`-claim-mode direct`), where `cma-dispatcher` creates each CMA session's Sandbox itself without a SandboxClaim, the preflight checks include this test. They take the Sandbox that the dispatcher would build from the SandboxTemplate and submit it as a dry-run create. The object includes the reference to the nonce Secret, the per-sandbox value that the pod's `fetch` container presents to prove its identity.

Two conditions must hold. The dry-run create has to pass, and the schema that the cluster serves may not drop any field. A Sandbox that is accepted with a field removed therefore fails the check.